The managing partner of a three-lawyer firm is listing which office tasks a new tool covers. She wonders whether it screens incoming clients for conflicts and whether it clears out old files. For the matter-workspace skill in the corporate-legal plugin (Anthropic's claude-for-legal repository), which manages a separate folder for each client matter, both answers are no.

The skill does not run a conflicts check. Conflicts are the practitioner's or firm's job, and the intake interview for a new matter captures what the user declares. The skill does not enforce retention either. Running `/corporate-legal:matter-workspace close <slug>` archives a matter by moving it to `matters/_archived/<slug>/`; it does not delete it. Closed matters remain readable for retention and conflicts purposes, but retention policy is out of scope for the skill.